Questions about fiddle-leaf figs and snake plants keep failing in the eval for a houseplant-care app built on the Claude API, because the answers give watering schedules without asking about light. The developer's quick patch adds both plant names to the system prompt along with the right advice.

Hill-climbing, the loop of running a fixed eval, reading failures, changing the app and running again, calls for a different patch. A change should describe the failure behavior and leave out the failure content. Here that means a rule such as "ask about light exposure before recommending a watering schedule." The plant names came from train cases, the ones read while iterating. Pasting their nouns or phrases into the prompt is the fastest route to overfitting: the train score rises, while the held-out test cases, which determine the final result, gain nothing.